`new Anthropic()` in the TypeScript `@anthropic-ai/sdk` v1 throws a `TypeError` if it receives more than one of `apiKey`, `authToken`, `credentials`, `config` and `profile`. A single `withOptions()` call has the same limit. Options set to `null` or `undefined` are not counted.

```typescript
// v0 sent the key and ignored `credentials`; v1 throws a TypeError
const before = new Anthropic({ apiKey, credentials });

// v1: authenticates to the Claude API with `credentials`
const after = new Anthropic({ credentials });
```